**I'm writing a parser for Claude API responses. When `claude-opus-5-6` uses tool search and then calls the tool it found, which block types should I handle?**

Expect three tool-related blocks in the assistant content, possibly with `text` blocks around them: the search call, its results and the call to the discovered tool.

```json
[
  { "type": "server_tool_use", "id": "srvtoolu_01ABC123",
    "name": "tool_search_tool_regex", "input": { "pattern": "weather", "limit": 10 } },
  { "type": "tool_search_tool_result", "tool_use_id": "srvtoolu_01ABC123",
    "content": { "type": "tool_search_tool_search_result",
      "tool_references": [{ "type": "tool_reference", "tool_name": "get_weather" }] } },
  { "type": "tool_use", "id": "toolu_01XYZ789", "name": "get_weather",
    "input": { "location": "San Francisco", "unit": "fahrenheit" } }
]
```

The response ends with `stop_reason: "tool_use"`. Run only the `tool_use` call. The `server_tool_use` block, whose ID starts with `srvtoolu_`, has already been executed by Anthropic and gets no `tool_result`.